**Credential storage and repeated Claude Code logins**

Credential storage is the usual cause when Claude Code keeps prompting for a login after its LLM gateway configuration has been removed. An LLM gateway is a proxy that an organization runs between Claude Code and the model provider, and it is generally not responsible for this symptom. Troubleshoot the repeated prompts as an authentication error in Claude Code, using its guidance on authentication errors, rather than as a gateway fault.